**`is_error` and `status`: choose one per block**

`is_error` flags a Claude API `tool_result` block as an error, and `status` reports `running`, `completed` or `failed`. A block may hold either field but never both, regardless of values. Even `is_error: false` next to `status: "running"` is not allowed. `status: "failed"` follows the same content rule as `is_error: true`: `content` has to be text, and it can't be empty.

```json
{
  "type": "tool_result",
  "tool_use_id": "toolu_01",
  "content": "Job 12 stopped before the tests finished.",
  "status": "failed"
}
```